**Q: "Files.Read.All" sounds alarming. Does it let Claude Desktop open every file in our tenant? And what do the sites, chat, and meetings ones cover?**

It doesn't. These are delegated Microsoft Graph permissions, so the Microsoft 365 connector in Claude for Government acts on the signed-in member's behalf and is limited to what that member can already open.

| Permission | What Claude can read |
| - | - |
| `Files.Read.All` | Files the member can open in OneDrive and SharePoint |
| `Sites.Read.All` | SharePoint site content and files the member can open |
| `Chat.Read` | The member's Teams chats |
| `OnlineMeetings.Read` | The member's online meetings |

All four are read-only and pre-selected as Default under **Access** on the Microsoft 365 card. They must also be added and approved on the Entra app registration.